There is no way to extend or shorten a file's expiry in the Claude Files API after the upload is done. A Java developer who picks one hour and later needs the file for a week cannot edit that setting on the stored file. The lifetime therefore has to be decided when building `FileUploadParams` in the Anthropic Java SDK (2.56.0 or later, without a beta header), where it is passed as `expiresInSeconds`.